`end_turn` on a thread does not rule out a budget pause in Claude Managed Agents. If a thread's final model request pushes spending across the cap and also finishes the turn, that thread's `session.thread_status_idle` event reports `stop_reason: end_turn`. The session as a whole still reports `budget_reached`. Thread-level stop reasons are therefore unreliable for detecting the pause, and client code should test the session-level `stop_reason` on `session.status_idle`.